**When I fetch or archive one tunnel certificate in Python, can I just pass the tunnel ID and certificate ID as two positional arguments?**

That won't fit the signatures. In the Anthropic Python SDK, the beta methods are `client.beta.tunnels.certificates.retrieve(certificate_id, *, tunnel_id)` and `client.beta.tunnels.certificates.archive(certificate_id, *, tunnel_id)`. The certificate ID comes first, and `tunnel_id` follows the `*`, which makes it keyword-only.

```python
cert = client.beta.tunnels.certificates.retrieve(certificate_id, tunnel_id=tunnel_id)
archived = client.beta.tunnels.certificates.archive(certificate_id, tunnel_id=tunnel_id)
```

The first line sends GET /v1/tunnels/{tunnel_id}/certificates/{certificate_id}, and the second sends POST /v1/tunnels/{tunnel_id}/certificates/{certificate_id}/archive. Both return a `BetaTunnelCertificate`.